`agent.tool_use` and `session.error` are two event types that a PHP loop over a Claude Managed Agents session stream (beta namespace) can report. On `agent.tool_use`, `$event->name` gives the name of the tool. On `session.error`, the message is read with the null-safe expression `$event->error?->message ?? 'unknown'`, which falls back to `unknown` if no message is present.

```php
match ($event->type) {
    'agent.tool_use' => print("\n[Using tool: {$event->name}]\n"),
    'session.error' => printf("\n[Error: %s]", $event->error?->message ?? 'unknown'),
    default => null,
};
```